# How to delete a memory store on Amazon Bedrock with curl

These steps call the Claude API's beta Delete a Memory Store endpoint on Amazon Bedrock. Decide before you begin that the store should go: the deletion can't be undone, and its ID can never be taken by another memory store.

1. **Set the target.** Put the ID of the store in `MEMORY_STORE_ID` and your region in `AWS_REGION`. The region becomes part of the host name, `https://bedrock.$AWS_REGION.amazonaws.com`, so the complete URL is `https://bedrock.$AWS_REGION.amazonaws.com/anthropic/v1/memory_stores/$MEMORY_STORE_ID`.

2. **Set the AWS credentials.** The request is signed with AWS Signature Version 4 (SigV4), the AWS request-signing scheme. The command reads `AWS_ACCESS_KEY_ID`, `AWS_SECRET_ACCESS_KEY` and `AWS_SESSION_TOKEN`. The key ID and secret go to curl's `--user` option joined by a colon, the token travels in the `x-amz-security-token` header, and `--aws-sigv4 "aws:amz:$AWS_REGION:bedrock"` turns on signing.

3. **Add the Anthropic headers.** The reference request sends `anthropic-version: 2026-10-21` and `anthropic-beta: managed-agents-2026-04-01`.

4. **Check the ID once more, then run the command.**

```bash
curl https://bedrock.$AWS_REGION.amazonaws.com/anthropic/v1/memory_stores/$MEMORY_STORE_ID \
    -X DELETE \
    -H 'anthropic-version: 2026-10-21' \
    -H 'anthropic-beta: managed-agents-2026-04-01' \
    --aws-sigv4 "aws:amz:$AWS_REGION:bedrock" \
    --user "$AWS_ACCESS_KEY_ID:$AWS_SECRET_ACCESS_KEY" \
    -H "x-amz-security-token: $AWS_SESSION_TOKEN"
```

`$AWS_REGION` occurs twice in this command, once in the host and once in the signing string, so a single variable supplies both.